**Which individual credential files does srt block in a Windows user profile? I mostly care about git, cargo and Gradle.**

All three are covered by the protected list in the Windows (alpha) profile read grant of Anthropic Sandbox Runtime (srt), meaning the files are never granted and are denied to the sandbox group. For git the files are `.git-credentials` and `.config\git\credentials`. For cargo they are `.cargo\credentials` and `.cargo\credentials.toml`. For Gradle they are `.gradle\enterprise\keys.properties` and `.gradle\develocity\keys.properties`. The remaining credential files are `.netrc`, `_netrc`, `.pypirc`, `.vault-token` and `.terraformrc`. Two feed sign-in caches are protected alongside them: `%LOCALAPPDATA%\.IdentityService` and `%LOCALAPPDATA%\MicrosoftCredentialProvider`.